**Q: Redacting a memory version from inside the sandbox gives me a 403. Is redaction special, or am I missing a permission?**

Redaction is one of a group of memory store calls that the Claude API already rejects with 403 from a `limited` cloud sandbox in Claude Managed Agents (beta). The group covers creating, updating or deleting memory stores or memories, archiving a memory store, and redacting a memory version. Swapping keys won't help, because the 403 applies with a key from any organization. Run the redaction from outside the sandbox.

Only API calls are restricted. Memory stores mounted under `/mnt/memory/` remain available as files, and the agent reads and writes them to the extent that each store's access mode permits.